**Q: Am I right that Zoom RTMS audio and video payloads need base64 decoding but transcripts and chat don't?**

That's right, and screen share belongs with audio and video. In the RTMS lifecycle guide of the partner-built Zoom plugin in anthropics/knowledge-work-plugins, audio (`msg_type` 14), video (15) and screen share (16) carry base64-encoded `content`. The handler decodes it with `Buffer.from(msg.content, 'base64')` and passes the buffer on with `msg.user_name` and `msg.timestamp`. Transcript (17) and chat (18) messages are used as text straight from `msg.content`, next to `msg.user_name`.

```javascript
case 14:  // Audio
  const audioBuffer = Buffer.from(msg.content, 'base64');
  processAudio(audioBuffer, msg.user_name, msg.timestamp);
  break;

case 17:  // Transcript
  console.log(`${msg.user_name}: ${msg.content}`);
  break;
```